**Q: Of everything in a weight management program, why did Wondr Health aim its AI coach at onboarding first?**

The early window carries a lot of risk. Participants who don't find their footing at the start can drop off before Wondr Health's program has had a chance to work, and that loss lands on three parties: the participant's health, the employer paying for the benefit, and Wondr's own retention. Staffing pressure was part of the picture too. Wondr's coaches were stretched thin answering high-volume, repetitive questions, and understanding a single participant's situation meant analyzing data across several systems. Onboarding therefore became the first phase of Wonda, the Claude-powered coaching layer that Wondr built with the engineering firm Blank Metal.